**Configured a status line, nothing shows**

*Added `statusLine` to my Claude Code settings. Bottom of the screen is empty. First things to check?*

Start with three checks on the script itself. Confirm that it is executable:

```bash
chmod +x ~/.claude/statusline.sh
```

Next, make sure it writes to stdout rather than stderr. Then run it by hand and verify that it actually produces output.

Two other conditions also leave the bar blank. One is a folder you haven't trusted: the status line stays empty until you accept the workspace trust dialog. The other is a failing script, because Claude Code displays output only after the script exits with code 0. On Windows with Git Bash installed, also look for backslashes in the `command` path and replace them with forward slashes.